A reply from Claude that lacks an `<intent>` tag leaves the intent empty in Anthropic's Python ticket routing example, and a missing `<summary>` tag does the same for the summary. When the tag is there, the code captures the text between the opening and closing tags and strips surrounding whitespace. Both extractions run on the response text, `summary_and_intent`, using `re.search` from the `re` library with the `re.DOTALL` flag:

```python
import re

intent_match = re.search(r"<intent>(.*?)</intent>", summary_and_intent, re.DOTALL)
intent = intent_match.group(1).strip() if intent_match else ""
```